**A conversation compacted at 500K tokens in Claude Cowork**

When a Claude Cowork conversation is compacted automatically at 500K tokens although the model's context window is a million tokens, that is the expected behavior of Claude Sonnet 5. It is one of nine models with 1M tokens in Claude Cowork on Pro, Max, Ultra, Team and Enterprise plans, and the 500K compaction note is attached to it alone. The other eight are Claude Sonnet 5.5, Claude Opus 4.7, 4.8, 5 and 5.5, and Claude Fable 5, 5.1 and 5.2.